Decoding a JWT-SVID, the short-lived JWT that holds a workload's SPIFFE ID, reveals what Idira Secure Workload Access issues for a Workload Identity Federation exchange with the Claude API. Do the decoding where the workload runs. On Kubernetes, that means `kubectl exec` in the application container; on VMs and bare metal, it means running the command as the workload's user. A JWT-SVID is a live credential, so never paste it into a web-based decoder.